**Quick cheat sheet for MCP field casing in the Java, PHP, C# and Go SDKs?**

For the Model Context Protocol (MCP) connector in Claude Managed Agents (beta), the spellings are these:

| JSON / Python | Java, PHP | C# | Go |
| --- | --- | --- | --- |
| `mcp_servers` | `mcpServers` | `McpServers` | `MCPServers` |
| `mcp_server_name` | `mcpServerName` | `McpServerName` | `MCPServerName` |
| `default_config` | `defaultConfig` | `DefaultConfig` | `DefaultConfig` |
| `permission_policy` | `permissionPolicy` | `PermissionPolicy` | `PermissionPolicy` |

The `url` field is `Url` in C# and `URL` in Go. Both of those languages also capitalize `Tools`, `Type`, `Name`, `Configs` and `Enabled`. The setting `default_config.enabled` is therefore `defaultConfig.enabled` in Java and PHP, and `DefaultConfig.Enabled` in C# and Go.